# Terminal walkthrough: one consistency call, line by line

This session queries the Access Transparency transparency log, a beta feature of Anthropic's Compliance API whose endpoints and response shapes can change during the beta. The goal is a consistency proof: hashes showing that today's log still extends a checkpoint (a signed statement of the log's state) saved earlier.

```bash
curl --fail-with-body -sS -G \
  "https://api.anthropic.com/v1/compliance/transparency_log/consistency" \
  --data-urlencode "from=1180" \
  -H "x-api-key: $ANTHROPIC_COMPLIANCE_ACCESS_KEY" \
  -H "anthropic-version: 2026-10-21"
```

**`from=1180`** is the tree size of the checkpoint on your own disk. The parameter is a required integer. Its floor is 1 and its ceiling is the tree size of the latest checkpoint, and a value outside those bounds gets `400`. The only other parameter, the string `organization_id`, is optional and is left out here.

**`x-api-key`** carries the Compliance API key, the same one used for the Activity Feed.

No parameter names the end point of the proof, because the proof always runs to the latest published checkpoint.

Three fields come back:

* `type` is always `transparency_log_consistency_proof`.
* `hashes` lists the proof hashes as base64 strings, ordered as RFC 9162 prescribes.
* `checkpoint` is a single string with the latest signed checkpoint. It is the checkpoint the proof extends to, and it carries the tree size.

Once the proof verifies, save the `checkpoint` string. The API never serves historical checkpoints, so after the log grows there is no call that returns this one again. The next run takes its `from` value from a checkpoint you kept.